Whether Anthropic has verified the identity of a plugin's developer can be read from the developer tier field of a Claude marketplace listing. The marketplace explains it this way: "Verified plugins come from developers whose identity Anthropic has verified." On the listing for Hookify, which lets users define rules that warn about or block unwanted Claude behaviors, that field reads Verified.